**Q: Our clinic does immigration and housing. Which documents does the legal-clinic draft skill list for those?**

The draft skill in Anthropic's legal-clinic plugin (claude-for-legal repository) gives a common template set for each practice area. Immigration has six documents: the I-589 asylum application narrative, client declaration, motion to change venue, motion to continue, FOIA request and country conditions summary.

Housing has four: the eviction answer, demand letter (repairs/deposit), motion to stay execution and discovery requests.

These lists are the common set. Claude matches a request against the clinic's own template set, which it reads from the clinic's CLAUDE.md configuration file.